Client ID Metadata Document (CIMD) is the recommended path for a Claude connector whose server URL varies per customer when Dynamic Client Registration (DCR) isn't available. The requirement applies customer by customer: every customer's authorization server must advertise both `"client_id_metadata_document_supported": true` and `"none"` in `token_endpoint_auth_methods_supported`. For a customer whose server doesn't, Claude normally falls back to DCR, and that fallback needs a `registration_endpoint`.